The system card for Claude Fable 5.2 (`claude-fable-5-2`) is the Anthropic document that presents the model's safety evaluations and deployment decisions. It is a joint document that also covers Claude Mythos 5.2, a model offering the same capabilities only to organizations verified through Anthropic's verification programs. It is published at https://www.anthropic.com/document/claude-fable-5-2-mythos-5-2-system-card.